A developer running a release-notes bot has been hand-writing wrappers around GitHub calls, even though an MCP server, a remote server that exposes tools, already exists for GitHub. Claude Managed Agents (beta, header `managed-agents-2026-04-01`) lets the agent declare such a server directly. The declaration goes in `mcp_servers`, a top-level array in the CreateAgent request body, and gives a type, a name and a URL.

```json
"mcp_servers": [
  {
    "type": "url",
    "name": "github",
    "url": "https://api.githubcopilot.com/mcp/"
  }
]
```

The `name` must be unique within the agent, so a second server cannot also be called `github`. An agent accepts up to 20 servers. The entry shown carries no credentials: MCP auth comes from vault credentials, which the developer supplies through the `vault_ids` array when creating a session that runs the agent.